Marcus is deciding whether to merge an outside contributor's work. The results list shows no failures, but several entries are marked as skipped, and he is tempted to count them as good news.

The contributing guide for Claude Code Action warns against that reading. In the anthropics/claude-code-action repository, jobs that call Claude show as skipped on pull requests from forks whose author lacks write access. The guide's examples are `claude-review.yml` and the jobs in the `test-*.yml` workflow files. A skipped status doesn't mean that the job passed.

The `test-*.yml` jobs run on `main` after the merge, so Marcus will see their results for this change only once it has been merged. Before that, the results he can check come from `ci.yml`, which runs the tests, the type check and the format check.